A developer who wants to know how many tokens a call to Claude consumed, or why the output ended where it did, can find both answers in what Google Cloud's Vertex AI returns to the server. The input and output token counts are reported as usage, and the cause of the ending is reported as the stop reason. The generated text itself is the message, which the server passes along to the web or mobile app for display.